**I'm new to administering our organization through the Claude API. Am I right that changing someone's role and taking them out of the organization use the same URL, just with different methods?**

Yes, that is right. In the Claude API beta reference, both operations act on the path for a single member, and the HTTP method decides what happens:

```
POST   /v1/organizations/users/{user_id}
DELETE /v1/organizations/users/{user_id}
```

The `POST` request is Update User, which updates the member's organization role. The `DELETE` request is Remove User, which removes the member from the organization. In both cases `{user_id}` is the user ID of the member you want to change or remove.